Intelligent file organization is a feature of cubic, the code review platform that chose Claude Sonnet 4. Claude groups and orders the files in a pull request by their dependency relationships instead of alphabetically, so developers review code in a logical sequence from top to bottom. In Anthropic's case study, co-founder Paul Sanglé-Ferrière said developers "don't even realize this is a problem until they experience cubic," after which they no longer need "mental gymnastics" to figure out what's going on.